**`anthropic.BetaTextBlockParam` in a Go handler's result**

`anthropic.BetaTextBlockParam` holds the text that a Go tool handler sends back to Claude. A pointer to it goes in the `OfText` field of `anthropic.BetaToolResultBlockParamContentUnion`, and the handler returns `nil` as its error. Numbers are converted to strings first, for instance with `fmt.Sprintf`. Handlers are the functions executed by the tool runner, a beta helper in the Claude Go SDK.

```go
return anthropic.BetaToolResultBlockParamContentUnion{
	OfText: &anthropic.BetaTextBlockParam{Text: fmt.Sprintf("%d", input.A+input.B)},
}, nil
```